**Do not wait for the whole session to go idle**

While other threads keep working, a beta Managed Agents session on Amazon Bedrock does not emit `session.status_idle`, since that requires all threads to be idle. An application that waits for it can leave a person's sign-in or consent request from an MCP server unseen. React straight away to `agent.mcp_elicitation` instead. The paused thread can also be identified: its `session.thread_status_idle` event carries the elicitation event's id in `stop_reason.event_ids`, with `stop_reason.type` set to `requires_action`.